**`"thread": {"type": "continue"}` and `previous_message_id`**

The `continue` type of the `thread` field extends an existing message thread (beta), a conversation that the Claude Messages API holds on the server briefly. In `messages`, send only what is new since the previous response. In `thread`, name that response by its `id`:

```json
"thread": {"type": "continue", "previous_message_id": "<previous response id>"}
```

The beta header `message-threads-2026-08-12` is needed here as on every request of the thread.